**Q: Some holdings in my client's drift report have a little † next to them under Current Allocation. Is Claude telling me to sell those?**

It is not. In the drift-analysis template of the portfolio-rebalance-review skill (Claude for Financial Advisors plugin), † marks a fund-health flag from the analytics platform, and its footnote reads "flagged by [platform]; not a recommendation".

Current Allocation is a table with the columns Asset Class, Value and % of Household, totalling 100%. Beneath it, the Fund health line lists the platform's flags per holding, as returned, each marked †. That line is omitted when the analytics pass did not run or when it returned no flags.